**Keeping the original sign-up date**

Viktor is registering long-standing customers of his note-taking app with the Claude API. Many joined years ago, and his export lists sign-up days as bare dates such as 2023-04-12.

The field he needs on `POST /v1/user_profiles` is `external_user_details.onboarded_at`, the time the entity opened its account with the platform. For an `application` profile (an individual end-user) it is when the end-user signed up. For a `passthrough` profile (a company the platform resells Claude access to) it is when the company became the platform's customer. The value uses RFC 3339 format and must be a complete timestamp no more than 1 minute in the future, so his bare dates are not enough.

```json
{ "external_user_details": { "onboarded_at": "2023-04-12T09:30:00Z" } }
```

The legacy `user-profiles-2026-03-24` and `user-profiles-2026-08-18` beta headers do not accept `external_user_details`; the latter takes top-level `external_user_onboarded_at`.